An approval returned by a `confirm` callable, the function that allows or refuses Claude's calls in the beta browser toolset of Anthropic's Python and TypeScript SDKs, applies to the page as the last state report showed it. The page can change before the approved call runs. Approving a `javascript_exec` or `file_upload` call therefore doesn't guarantee that the page still matches that report at execution time.